**We had a spending spike yesterday afternoon and I want hour-by-hour numbers. The Claude cost report has a `bucket_width` option, so I can just ask for hours, right?**

No, the legacy Get Cost Report endpoint of the Claude API can't break costs down by hour. On `GET /v1/organizations/cost_report`, the optional `bucket_width` query parameter does control the time granularity of the response, but it accepts exactly one value, `"1d"`. That value is also the default, so sending the parameter and omitting it produce the same granularity.

Every bucket this endpoint returns therefore spans a day. You can see what yesterday cost in total, but the response won't isolate the afternoon.